**A quoted hook command gets printed instead of run**

PowerShell treats a line made only of quoted strings as text to print, so a Claude Code hook configured as `"command": "\"C:\\Tools\\guard.exe\""` never launches `guard.exe` there. On Windows without Git Bash, Claude Code can block the call and report this as `PowerShell started no program`. Some hooks really are meant to print text, such as a JSON object. For those, the remedy is adding `"shell": "powershell"`, after which the hook finishes with exit code 0. A hook that should run a program needs a different fix.